Claude Opus 5.5 at `xhigh` effort was measured in a single run on Anthropic's SWE-bench Pro subset, within the runs of September 19 to 20, 2026. Its score came out about 1.4 points above the `high` effort score, and its cost was 2.5 times the cost of `high`. Every turn was capped at 16,384 tokens. That cap cut off 2 attempts at `xhigh` and no attempts at `low`, `medium`, or `high`.